Having a Pro or Max subscription was not enough on its own to get launch-day access. A subscriber also had to use cloud sessions in Claude Code and have no existing projects on the web or desktop, and the beta went only to select people in that group. A waitlist was open to Pro and Max subscribers still without access. These were the terms on September 17, 2026 for Anthropic's redesigned Claude projects.